**Path B: in-sandbox pymongo for Claude Managed Agents**

Path B is the second of three MongoDB connection options in the Claude Cookbook recipe "Fraud Review Agent with MongoDB Atlas and Claude Managed Agents", published June 22, 2026. It places the Python MongoDB client, `pymongo`, inside a sandbox that you run on your own infrastructure. The agent then queries MongoDB straight from its bash tool, and the connection string is supplied as `MONGO_URI`, an ordinary container environment variable. Choose Path B only for self-hosted sandboxes. On a cloud sandbox, the connection string would land in session history.